**Q: I'm new to Excel models and the one from Claude's initiating-coverage skill has text in different colors. What do the colors mean?**

Each color tells you what kind of cell you are looking at. Task 2 (Financial Modeling) of the initiating-coverage skill, in the equity-research plugin of Anthropic's anthropics/financial-services repository, uses a four-color scheme that it describes as industry standard. Blue text marks hardcoded inputs, the values a user can change. Black text marks formulas and calculations. Green text marks links to other sheets in the workbook. Red text marks errors or flags, and these should be resolved. To try a different assumption, look for a blue cell, since those are the ones meant for editing.